**Q: Walk me through what the `clearance` skill in claude-for-legal's IP Counsel plugin does, start to finish.**

The `ip-legal` trademark clearance skill in anthropics/claude-for-legal lays out these steps for Claude:

1. Read the practice profile, the plugin's `CLAUDE.md` configuration file.
2. Run intake on the mark, goods/services, classes, jurisdictions and visual/stylization.
3. Run a knockout check for intrinsic bars, such as a generic or descriptive term.
4. Search for similar marks using whatever is connected.
5. Walk the likelihood-of-confusion factors, flagging each without concluding.
6. Write a triage memo carrying the work-product header for the user's role.
7. End with recommended next steps, adding the non-lawyer gate if the user's role is non-lawyer.

The memo is a triage and never states that the mark is clear.